**Who does what: the Keycloak administrator and the Claude Managed Agents operator**

When Keycloak is the authorization server for a self-hosted Claude Managed Agents deployment, two people share the work. The operator runs the deployment, which signs workload authorization grants. The administrator runs the Keycloak realm that accepts them.

**Before first use.** The realm isn't ready until the tests for accepting grants have run, and the operator's tests count among them. One of those is a scope test: against Keycloak, the scope that it adds is `roles`, and the required outcome is `invalid_scope`. The test with another audience is covered in the realm, by changing the MCP server's URL in every scope's mapper and undoing the edit afterward.

**The test agent.** The administrator creates its user by the usual steps for an agent: a user with no group, role assignments, and a link to the identity provider. This user gets the role of every scope, which puts all scopes in the hands of whoever can start the test agent's sessions. The administrator removes the user after any round of testing.

**Around upgrades.** The operator should speak first. If an upgrade brings a different `sub` or `platform` value, Keycloak fails the grants until the administrator updates the users' identity provider links (for `sub`) or the client profile (for `platform`). After any upgrade, the tests run again at a time when no agent works.

**When something else changes.** A change to roles calls for the role removal test, which takes one role at a time from the test user. A failed test calls for a fix to that check, followed by every test from the start.